**Q: How do I tell from tau2-bench's output whether the agent passed a task?**

Open the run's `results.json`, which tau2-bench writes to `data/simulations/<name>/results.json`. The tau2-bench reference file of the eval-audit-and-sweep skill, from Anthropic's "Picking the Right Model" workshop, describes each of these files as holding a `simulations` list. Within each simulation, the outcome sits at `reward_info.reward`, and a value of 1.0 means a pass. Counting the simulations at 1.0 gives the number of passes in that file:

```python
import json
d = json.load(open(p))  # p is the path to a results.json
passes = sum(1 for s in d['simulations'] if s['reward_info']['reward'] == 1.0)
```